# How to run a one-off Claude Code task from a script

**1. Start from the print flag.** Adding `-p` or `--print` with a prompt makes a `claude` command non-interactive. `claude -p "What does the auth module do?"` prints a response, and `claude -p "Find and fix the bug in auth.py" --allowedTools "Read,Edit,Bash"` carries out a task with three tools approved in advance.

**2. Pick companion options.** Three appear often alongside `-p`:

- `--allowedTools` auto-approves tools.
- `--output-format` produces structured output.
- `--continue` continues a conversation.

**3. Set up credentials for bare mode.** The `--bare` flag speeds startup by skipping auto-discovery of hooks, skills, MCP servers, CLAUDE.md and similar configuration. It also changes authentication: Claude Code ignores your claude.ai login, your Console login, and the `CLAUDE_CODE_OAUTH_TOKEN` variable. To reach the Anthropic API, create a key in the Claude Console and put it in the `ANTHROPIC_API_KEY` environment variable, or provide an `apiKeyHelper` in the JSON given to `--settings`. On Amazon Bedrock, Google Cloud's Agent Platform, and Microsoft Foundry, the provider's own credentials are read as usual.

**4. Run the task.** With `ANTHROPIC_API_KEY` already set, this command summarizes a file:

```bash
claude --bare -p "Summarize README.md" --allowedTools "Read"
```

Because the Read tool is pre-approved, the call completes without a permission prompt. Being signed in with a subscription is not a substitute for step 3, since bare mode doesn't use that login.